**Q: Do resumption tokens work with batch prediction on Claude Models on Google Cloud (Google managed)? Either getting one out or putting one in?**

Neither direction works. A resumption token is what Resumable Messages (beta, header `resumption-2026-10-08`) returns so that a follow-up request can continue a paused turn. A request that runs inside a Google Cloud batch prediction job isn't given one, so its output can't be resumed with a token. Such a request also can't send one, which rules out using a batch prediction job to continue turns that paused elsewhere.

Resumable Messages itself is available on the Google-managed platform. When a turn needs to be resumable, send its requests outside batch prediction jobs.